Long support calls and high frustration are what follow when customers cannot explain what is wrong or cannot get through a complex form. That is the problem statement of the customer support co-browsing use-case guide in the Zoom plugin for Claude (anthropics/knowledge-work-plugins). The remedy it describes is to give the agent a live view of the customer's browser, where the agent can help directly while privacy controls protect sensitive data. The tool the guide uses to build this is the Zoom Cobrowse SDK.